# Custom OpenTelemetry collectors in Claude for M365

Claude for M365 is the set of Claude add-ins for Excel, PowerPoint, Word, and Outlook. An organization can route the add-ins' audit trail, including prompts, tool inputs and outputs, and document references, to an OpenTelemetry (OTEL) collector that it operates. Running the collector puts retention and encryption under the organization's control and lets it feed the data into a SIEM or observability platform.

The capability is available to Claude Enterprise organizations and to direct-provider deployments on Amazon Bedrock, Google Cloud Vertex AI, Microsoft Foundry, or an LLM gateway.

## The shape of the data

Once a collector is configured, the add-in sends trace data for every user turn. A turn becomes a tree of spans that covers the prompt, model calls, tool executions, and context compaction. An uploaded file gets its own span, which sits outside that tree.

Each span is sent when it ends. The root of the tree, `agent.query`, holds the prompt and ends with the turn: when Claude finishes, the user presses Stop, an error ends the turn, or the user starts a new chat. The prompt therefore arrives at the end of its turn.

## What the spans contain

In the standard setups, meaning any collector that is not delivered by an administrator-managed settings document, all span attributes are included. They carry prompt text, tool inputs and outputs, and document URLs. The allowlist filter that strips sensitive attributes on the Anthropic path does not run here. Assistant response text is not included in these setups.

The organization owns the collected data. When it scopes access controls and retention, it should treat the endpoint as containing prompt, document, mailbox, and calendar content.